Streaming over server-sent events is one of two ways to read what a Claude Managed Agents session has emitted; polling is the other. A Ruby script that only wants a log of event types and IDs can skip `stream_events`, request the event list, and go through all of its pages. In the Ruby SDK's beta namespace, the listing comes from `client.beta.sessions.events.list`, and `auto_paging_each` continues from one page to the next:

```ruby
client.beta.sessions.events.list(session.id).auto_paging_each { |event| puts "#{event.type}: #{event.id}" }
```

Here `session` is a session object created earlier, and its `id` selects whose events are returned.